Tendai plans conferences. She begins building a seating chart with Claude in a browser at the office, then emails notes to herself so she can carry on from her phone on the train. The venue contracts sit in a folder on her laptop, and she would like Claude to work with those too.

The unified Claude experience, shown on Team plans as Chat and Cowork unified, makes the emails unnecessary. Work moves across devices, so a task she starts on the web can be picked up on desktop or mobile.

For the contracts, she can link her computer through Claude Desktop, which lets Claude work with local folders and applications. Linking is optional, and colleagues who don't need local access can skip it. If her organization has turned off Computer access, web, mobile, and scheduled tasks can't use the linked computer.